The 1M-token context window applies to every Claude model available on Microsoft Foundry, with two exceptions. Claude Haiku 4.5 is limited to a 200k-token context window there, and so is Claude Opus 4.5, which is deprecated. Other models in the Foundry lineup, such as Claude Haiku 5.5, Claude Sonnet 5.6 and Claude Opus 5.6, have the full 1M tokens.